**When am I supposed to run `prompts/05-survey-build.md` from Anthropic's Claude Code Migration Kit? Right after I start translating files?**

No, it comes later. In the kit (GitHub repository anthropics/code-migration-kit-with-claude-code), this prompt belongs to Step 4, which starts only after the translation queue is empty. The prerequisite is a Step 3 queue at zero, which you confirm with:

```
queue_runner.mjs status
```

There is also a case where you should not run it at all. If Step 4 dissolved into Step 3, as the kit's README describes, skip the prompt entirely. The reason given is that your cheap referee, the check that judges the translated code, already ran inside the Step 3 loop.